**I teach an intro politics class and I'd love to show my students how views of Trump differ between, say, younger and older people, or by how much schooling someone has had. Am I right that The Economist - Graphs plugin for Claude can split its answers up that way?**

Yes. The plugin's listing in the Claude marketplace says that answers can be broken down by age, education, race and sex. Your two examples match the first two of those categories: younger against older respondents is an age breakdown, and amount of schooling is an education breakdown. Race and sex are the other two groupings that the listing names. The figures come from The Economist's Trump tracker, which The Economist - Graphs retrieves and visualises, and which has information on the president's popularity nationally, by state and on various issues.